A backend developer at a small logistics company already works in Claude Code every day, and her team has just started using Endor Labs for application security. She wants to know whether there is a ready-made way to bring Endor Labs into Claude Code, and what it is called when she looks in the Claude plugin marketplace.

The listing she needs is the Endor Labs Agent Kit. Its marketplace address ends in `ai-plugins` (the full page is claude.com/marketplace/plugins/ai-plugins), and its description refers to the plugin as Endor Labs AI Plugins. The listing's one-line summary reads: "Endor Labs workflow agents and setup for Claude Code." So the two names, Endor Labs Agent Kit and Endor Labs AI Plugins, point to the same marketplace entry, which supplies workflow agents and a setup process for using Endor Labs from within Claude Code.